The Tahoe Lead Removal Project's method, as Anthropic's case study sets it out, was to use Claude to synthesize historical documents, regulatory requirements and technical specifications. The case study argues that this is a replicable framework for other communities, allowing grassroots groups to match corporate expertise and to approach companies as informed stakeholders offering viable solutions, not as adversaries making demands. Organizer Evan Dreyer put his advice this way: "Instead of getting mad, get involved."